**Q: I keep hearing the name Claude Science. What is it, in plain terms?**

Claude Science is Anthropic's agentic research app for the digital workflows core to scientific progress. Its scope runs from planning research, through running the analysis, to explaining the results, and the scientist does all of it through natural language with Claude. "Agentic" here means the agent carries out the work: Anthropic compares the app to a Jupyter notebook in which the agent is driving.

Anthropic describes Claude Science as an "AI daily driver." The stated purpose is to take the toil out of science so that researchers spend their time on the work only they can do.